`client.beta().environments().delete(...)` removes a Claude Managed Agents environment through the beta namespace of the Anthropic Java SDK. It takes the environment ID and carries one precondition: it works only if no sessions reference that environment. A session is tied to an environment through `.environmentId(environment.id())` on `SessionCreateParams.builder()` when the session is created.

```java
client.beta().environments().delete(environment.id());
```